**How do I stop users from adding GitHub repo files to their projects?**

Set `get_file_contents` to `"blocked"` in the `toolPolicy` field of the local GitHub connector's `managedMcpServers` entry. That switches off the feature in Claude Desktop 20.12914.0 or later (third-party inference) that copies repository files into a project's folder on the device. The block has a side effect: Claude can no longer read files in repositories either. Copies already in a project are removed the next time the user opens the project's page or Claude works there. Edited copies stay, and all copies stay while the user's GitHub sign-in is expired or revoked, GitHub can't be reached, or your GitHub IP allow list refuses the device.